**Q: Why does `async_mcp_tool` want my MCP client as a second argument, and what actually runs the tool when Claude asks for it?**

The helper `async_mcp_tool(tool, mcp_client)`, from `anthropic.lib.tools.mcp` in the Anthropic Python SDK, takes one Model Context Protocol (MCP) tool together with the client session you manage, and converts it into a Claude API tool for the SDK's tool runner. The runner, `client.beta.messages.tool_runner()`, handles tool execution automatically, so you write no execution step. Call the helper once for each tool:

```python
from anthropic.lib.tools.mcp import async_mcp_tool

tools_result = await mcp_client.list_tools()
runner = client.beta.messages.tool_runner(
    model="claude-opus-5-6",
    max_tokens=1024,
    messages=[{"role": "user", "content": "What tools do you have available?"}],
    tools=[async_mcp_tool(tool, mcp_client) for tool in tools_result.tools],
)
final_message = await runner.until_done()
```

Here `client` is an `AsyncAnthropic()` instance, and `mcp_client` is an initialized `ClientSession`.